To find a particular usage meter in a `/usage` report, such as the `weekly_all` meter, match on the meter kind the server assigns and leave labels out of the logic. In the TypeScript Agent SDK, that value is the `kind` field of a row in `rate_limits.limits` of `SDKUsageReport`; other example values are `session` and `weekly_scoped`.

```typescript
function weeklyAll(report: SDKUsageReport) {
  return report.rate_limits?.limits?.find((row) => row.kind === "weekly_all");
}
```

Arranging rows for display uses a different field, `group` (such as `session` or `weekly`), with the server's order kept. `SDKUsageReport` is experimental and first exported in v0.3.273.